A solar-installation quoting tool has one GitHub Actions workflow chosen to look after access settings for all its other automated jobs. The admin has the Claude Console open and wants to know where to click.

She is bootstrapping a workload that manages Workload Identity Federation (WIF) through the Admin API:

1. Open the Workload identity page at `platform.claude.com/keys/workload-identity`.
2. Select **Connect workload** and create one federation rule for the workflow.
3. Under **Advanced rule options**, set the rule's OAuth scope to `org:admin`.
4. Let the wizard create the new service account with the Admin organization role, or pick an existing admin service account as the target when asked.

The rule should match one exact workload identity and never a broad pattern. For GitHub Actions that means a protected branch, such as `repo:my-org/my-repo:ref:refs/heads/main`.